An `"errored"` result from the Claude API's Message Batches API, which runs Messages API requests asynchronously, does not always point to a bad request. If its error type is anything besides `"invalid_request_error"`, the failure counts as a server error and the request is safe to retry. Only the `"invalid_request_error"` case needs a fix first. In the Anthropic Python SDK the check looks like this:

```python
if result.result.type == "errored":
    api_error = result.result.error.error
    if api_error.type != "invalid_request_error":
        print(f"[{result.custom_id}] Server error - safe to retry")
```